**How many IAM roles does the EFS bucket template create, and can my customer deploy the copy from the docs?**

*My customer's cloud team wants to apply the CloudFormation template printed in Anthropic's docs for their Enterprise Frontier Safeguards bucket. Is that fine, and which roles will it add?*

Don't deploy that copy. Anthropic publishes it for review only, so that a team can read each role's full policy. Your customer runs only the file from the **Connect storage** dialog box.

The template for an Enterprise Frontier Safeguards (EFS) customer-held Amazon S3 bucket defines seven IAM roles: ingest, read, maintenance, media-erasure, verify, transcripts and review. Their names follow the pattern `anthropic-efs-${RoleDigest}-<purpose>`. The role for writing retained data, for example, is named like this:

```yaml
RoleName:
  Fn::Sub: "anthropic-efs-${RoleDigest}-ingest"
```

The media-erasure role likewise ends in `-media-erasure`.